**My JWT library is configured to require `typ: JWT`. Will that work for workload authorization grants from Claude Managed Agents?**

It won't, because the grant uses its own type. The grant is a short-lived JWT identifying an agent and its organization (beta, available by request), and its header decodes to this form:

```json
{
  "alg": "ES256",
  "typ": "oauth-wag+jwt",
  "kid": "key-..."
}
```

Configure the library to require `oauth-wag+jwt` for `typ`. The `kid` value names the customer issuer's key that you verify the signature with. The `alg` value must equal the `alg` of that key, which is currently `ES256`. Never accept `none` or an HMAC algorithm.